# Four mistakes that come from borrowing another team's Claude Opus 5.6 plan

Migration steps for Claude Opus 5.6 depend on the model that the Messages API code uses today. A plan copied from a neighboring team can add needless work or hide a required step.

**A Claude Sonnet 5.5 team searches only for `disabled`.** The thinking type to remove from Claude Sonnet 5.5 code is `between_tools`. That team also sets the effort level explicitly and, on Amazon Bedrock, swaps the `computer_20251124` tool for the computer use toolset. Any Sonnet model named as an advisor or a fallback has to be replaced, a step that applies to Claude Sonnet 5.6 code too.

**A Claude Opus 5.5 team schedules thinking and tool choice rewrites.** Removing a thinking type, replacing forced tool use, and setting effort explicitly are not steps for Claude Opus 5.5. The team does need to review requests that ask for fast mode, limit every batch request to 128,000 output tokens, and replace `computer_20251124` with the toolset if it runs on Amazon Bedrock.

**A Claude Opus 4.6 team misses the Google Cloud endpoint step.** Plans written for newer models don't contain it. Code that starts from Claude Opus 4.6, 4.5, or 4.1 and calls the model through Claude Models on Google Cloud (Google managed) needs a global or multi-region endpoint for Claude Opus 5.6.

**A multi-account team reuses a Sonnet plan.** The account step is absent when the starting model is Claude Sonnet 5.5 or Claude Sonnet 5.6. It does apply from Claude Opus 5.5, 5, 4.8, 4.7, 4.6, 4.5, 4.1, and Claude Sonnet 5. If you come from one of those and use several accounts, keep each conversation in its original account or in a linked one.